`disposition` and `disposition_set` are the Zoom Contact Center scope resources for dispositions and disposition sets. In the granular OAuth scopes reference of the Zoom plugin, kept in Anthropic's knowledge-work-plugins repository, each has read for getting one item, write for creating, plus update and delete, as in `contact_center:write:disposition_set:admin` for creating a set. The list endpoints are mapped to other scopes:

```
contact_center:read:list_dispositions:admin
contact_center:read:list_disposition_sets:admin
```